**Is it `anthropic/anthropic` or `anthropics/anthropic` in `required_providers`?** *I'm typing it from memory, and I figure a near miss just fails harmlessly.*

The namespace has an "s": `anthropics/anthropic`. Declare the Anthropic Terraform provider, which is in beta, like this:

```hcl
terraform {
  required_providers {
    anthropic = {
      source = "anthropics/anthropic"
    }
  }
}
```

No other address is official, and a near miss isn't something to treat as harmless. A provider runs with access to your Anthropic credentials, so one installed from a different address could read them. Copy the address exactly instead of recalling it, and check the spelling before you run `terraform init`, the command that installs the provider from the Terraform Registry.